**Q: I set `allowed_domains` for web fetch in Claude Managed Agents. That's the only thing deciding what the session can reach, right?**

Not quite. `allowed_domains` and `blocked_domains` are the settings that restrict web search and fetch, but two other things also apply in a session: `allowed_hosts` and your organization's web settings in the Console. When access differs from what your domain list suggests, check those as well.

The domain lists have rules of their own, with validation errors to match, so confirm the accepted form before filling them in. The Web Search & Fetch Restrictions page of the Managed Agents docs on platform.claude.com covers those rules, how the other settings apply, and changes made mid-session.